**Q: I add up `total_cost_usd` from every result in a multi-turn Python Agent SDK session, and the total grows way faster than it should. What am I doing wrong?**

You're counting earlier turns repeatedly. In streaming input mode, both `total_cost_usd` and `model_usage` (the per-model usage dict) on `ResultMessage` are cumulative across turns. Each new result already includes what came before, so read the latest result instead of summing.

Resumed sessions carry history as well: a call that resumes a session also counts the totals restored from that session's earlier calls. The `usage` dict behaves differently, since in streaming input mode it is per-turn and covers the main loop only.

```python
def session_cost(results):  # list of ResultMessage objects, in order
    return results[-1].total_cost_usd
```